**My Kubernetes workload gets `Authentication failed` when it trades its service account token for Claude API access. That's the whole message. Am I missing a detail somewhere in the error?**

The error itself won't explain the cause. When a Workload Identity Federation token exchange fails, the response is an opaque `401` of type `authentication_error`, with `Authentication failed` as its message. To learn why the exchange was denied, open the authentication history page in the Claude Console at `platform.claude.com/keys/workload-identity?tab=history`, which shows the deny reason. On the Kubernetes side, the cause seen most often is a mismatch in the JWKS, the set of keys that Anthropic uses to validate the token's signature.